**`allowedWorkspaceFolders[].mode` in Claude Desktop**

`allowedWorkspaceFolders[].mode` is an enum subfield on entries of the `allowedWorkspaceFolders` managed configuration key. Claude Desktop added it in v1.26832.0 (2026-08-06). Setting it to `ro` makes that folder read-only in Cowork. The enforcement is narrower in Code, where the mode is enforced for file tools only, so `ro` does not mean the same thing in both places.